Project profitability is not authoritatively stated by a financial summary that Claude produces from Harvest data through the marketplace plugin. What such a summary rests on is the set of invoice line items returned by Harvest. Both the basis and the caveat are given in the Claude marketplace listing for Harvest, the plugin for tracking time and reviewing projects, budgets and invoices.